**One person affected, or everyone**

How far a comment loading problem reaches on claude.ai's Security posture page depends on its cause. A failure to load the comments for a single user can go away on reload, and colleagues might never see it. A single stored comment that the page cannot load reaches all members, since the organization's comments load together; reloading might not help, and the faulty comment is not identified. Both causes produce the "couldn't be loaded" message on attestations.